A Python service tags photos' captions for a stock-image marketplace, and its developer wants Claude Opus 4.6 through the company's AWS account with traffic routed through the United States. She expected to build HTTP requests by hand.

Anthropic's Python SDK includes `AnthropicBedrock`, a client for Amazon Bedrock's `bedrock-runtime` endpoint. Models numbered 4.6 or lower don't support API version `2026-10-21` on Bedrock, which the latest SDK sends by default, so she installs the earlier major version:

```bash
pip install -U "anthropic[bedrock]<2"
```

```python
from anthropic import AnthropicBedrock

client = AnthropicBedrock(aws_region="us-west-2")

message = client.messages.create(
    model="us.anthropic.claude-opus-4-6-v1",
    max_tokens=256,
    messages=[{"role": "user", "content": "Hello, world"}],
)
```

The `us.` prefix on the model ID selects the US regional endpoint (CRIS), which guarantees routing through that geography. The `aws_region` argument sends the request to `us-west-2`, one of the regions that the prefix covers.